One entity can end up listed under several different name strings across an IP portfolio, and an asset's `owner` field can name an entity that is not currently active. The first situation calls for cleanup. The second, which is tested against the entity register when one is available, may mean that an assignment needs to be recorded. Anthropic's ip-legal plugin, in the claude-for-legal repository, surfaces both through the ownership hygiene check of `/ip-legal:portfolio --audit`.